CA fingerprints let an Owner check which certificate authorities (CAs) on a Claude Enterprise MCP tunnel belong to known installs. The check is done once for each setup token, since revoking a token leaves in place any CA that it added. Print the fingerprint of every install of the tunnel, counting stopped ones and any that share a cluster or host, and have the Owner compare them with **Certificates** on the tunnel's page. An added host uses its first host's CA. Don't expect a forward proxy's CA among them.